A computer science student hits a failing check and wonders whether the coding agent could peek at the finished answers or loosen the test. In Anthropic's "Ship Your First Managed Agent" workshop, the notes in `AGENTS.md` rule out both.

The coding agent may edit only `agent.py`, plus the files listed as optional changes (two prompts, the memory seed files and the postmortem skill) when the learner asks. Four files are fixed: `provided.py`, `state.py`, `check.py` and `cleanup.py`. The test is `check.py`, so it cannot be changed.

The `solutions/` folder is the answer key, and the coding agent is told not to open it. It works instead from the comments on the stub functions (the unfinished placeholders in `agent.py`) and from the installed `anthropic` package, fixing failures until the check passes.